**Which role did a service account receive when it joined a workspace?**

The role granted to a service account at the moment it becomes a workspace member, such as `workspace_developer`, is recorded in the Claude Compliance API in a field called `workspace_role`. Code that reads it has to handle a missing or null value, because the field is declared as an optional string or null. It belongs to the activity that `GET /v1/compliance/activities` returns for a service account being added to a workspace, whose type is `platform_service_account_workspace_member_added`.